Tracing Claude API traffic from Ruby yields data at the level of single requests: every request the SDK sends produces its own span, which can be delivered to an observability platform. The Anthropic Ruby SDK (the `anthropic` gem) does this when the application has a tracer provider registered. The tracing standard involved, for both the provider and the spans, is OpenTelemetry.